Five effort levels can be requested for an agent in the Claude Managed Agents beta: `low`, `medium`, `high`, `xhigh`, and `max`. A bare model ID string such as `"claude-opus-5-6"` has no room for a level, so the agent's `model` has to be sent as an object instead. In that object the level goes under the key `effort` (`Effort` in the C# and Go SDKs), either as the plain string or as an object like `{"type": "high"}`. This Python call creates an agent on Claude Opus 5.6 at the `high` level:

```python
agent = client.beta.agents.create(
    name="Coding Assistant",
    model={"id": "claude-opus-5-6", "effort": "high"},
)
```